An engineering director at a retail chain must decide which of her developers should lead AI projects. Several write good code, and she wants to know which habits distinguish those who will matter most to the business.

Anthropic describes such habits in presenting Claude Frontier Academy, its program for building hands-on skills with Claude. It says the engineers who drive the most value share a way of working. They choose the problems worth solving, build on the company's own systems and data, get the work through security review, and change how the teams around them work. Then they teach others, and the skills spread through the company. Anthropic adds that one team like that can change how a business operates, and that the companies moving fastest with AI are turning a few of those people into many. The director can compare her developers against that list.